# How to Retrieve a User Profile from the Claude API with curl

A user profile is the Claude API's record of an entity that a platform serves, such as an end-user. These steps fetch one through Get User Profile, a beta endpoint, on `api.anthropic.com`.

**1. Set two variables.** Put the profile's ID in `USER_PROFILE_ID` and your API key in `ANTHROPIC_API_KEY`.

**2. Send the request.**

```bash
curl https://api.anthropic.com/v1/user_profiles/$USER_PROFILE_ID \
    -H 'anthropic-version: 2026-10-21' \
    -H "Authorization: Bearer $ANTHROPIC_API_KEY"
```

The key travels as a bearer token in the `Authorization` header.

**3. Add optional headers if you want them.** The endpoint accepts three, and all three are optional:

- `anthropic-version`, a string, which the command above sets to `2026-10-21`
- `anthropic-beta`, an array of AnthropicBeta values
- `anthropic-workspace-id`, a string

**4. Read the result.** A sample 200 response carries twelve top-level fields: `id`, `access_type`, `created_at`, `enforcement_actions`, `enforcement_status`, `external_user_details`, `metadata`, `name`, `policy_attestations`, `programs`, `type` and `updated_at`.

**5. Compare the simple values.** In that sample, `type` is `"user_profile"` and `access_type` is `"application"`. The `enforcement_status` field reads `"unrestricted"`, and `enforcement_actions` is an empty array. Both `created_at` and `updated_at` are timestamps written like `"2026-03-15T10:00:00Z"`. These are the values of one sample profile, so they show the shape of the data and are not a list of every value a field can hold.